**Q: What does Claude Code do when it gets a 400 error with no clear cause behind our gateway? Some features seem to vanish afterward.**

That's the recovery behavior introduced in Claude Code 2.1.347 (December 14, 2026). For unexplained 400 errors behind gateways and on Bedrock, Vertex and Foundry, Claude Code works in two steps: it retries once, and then it turns off optional API features. Those features stay off until you run:

```
/clear
```

So if a session behind a gateway or on one of those clouds hit an unexplained 400 error and then seemed to be missing something, the optional API features were probably switched off as part of recovery, and `/clear` is what ends that state.